The author of a sandboxed SEO-audit agent for marketing agencies needs one small Python helper that saves each fresh token where the agent's client can read it, privately and without partial writes.

The tokens are agency OAuth access tokens from Linked billing, in the Claude Platform OAuth beta. This function must run in the sandbox as the agent's user. It makes a `0700` `credentials` directory, writes JSON to a `0600` temporary file in it, and swaps that file in under the profile's name. The `expires_at` value is in Unix seconds.

```python
import json
import os
import tempfile
from pathlib import Path


def write_credentials_file(
    config_dir: Path, profile: str, token: str, expires_at: int
) -> None:
    credentials_dir = config_dir / "credentials"
    credentials_dir.mkdir(mode=0o700, parents=True, exist_ok=True)
    body = {"type": "oauth_token", "access_token": token, "expires_at": expires_at}
    handle, temporary_path = tempfile.mkstemp(dir=credentials_dir)  # mode 0600
    with os.fdopen(handle, "w") as temporary_file:
        json.dump(body, temporary_file)
    os.replace(temporary_path, credentials_dir / f"{profile}.json")
```